# Troubleshooting List Workspaces For Service Account

This entry covers problems with `GET /v1/organizations/service_accounts/{service_account_id}/workspaces`, the beta Claude API endpoint that lists a service account's workspace memberships.

## The credential is not accepted

**Likely cause:** the request uses an Admin API key, or a token that lacks the required scope. Admin API keys are not accepted here.

**Fix:** authenticate with an OAuth access token that has the `org:admin` scope. There are two ways to get one: `ant auth login --scope org:admin`, or a workload identity federation rule.

## A later page returns a 400 invalid-request error

**Likely cause:** the `page` cursor, the value copied from an earlier response's `next_page`, does not match an active membership. A cursor that was valid when it was issued stops matching after any of three events:

- The membership is removed.
- The workspace is deleted.
- The service account is archived.

**Fix:** discard the cursor and restart pagination from the first page by sending the request with no `page` parameter.

## The list is empty

**Likely cause:** the service account is archived. The endpoint returns memberships only for as long as the account is active, and a request for an archived account that carries no `page` cursor produces an empty list.

**Fix:** check whether the account has been archived before concluding that it never had any memberships.

## A 400 error is followed by an empty list

Archiving explains both symptoms together. If the service account is archived partway through pagination, the cursor in hand stops matching and the next request fails with the 400 error. Restarting from the first page then yields the empty list, because the account is no longer active.